**`BetaAbstractComputerToolset20260801`**

`BetaAbstractComputerToolset20260801` is the beta class for the computer use tool in the Claude Python and TypeScript SDKs. A driver, the code that operates the desktop, is a subclass with one method for each tool, such as `screenshot` or `left_click`. You can start from a partner's driver. For writing your own, the claude-quickstarts repository has a minimal VNC example under `computer-toolset`, in Python and TypeScript, which is not production code.

```python
from anthropic.tools.computer import BetaAbstractComputerToolset20260801
```